**Someone asked me which Claude API version our Rust app uses. I gave them the `anthropic` crate's version number, and they said that's something else. What did they mean?**

They meant the API version. Every request to the Claude API uses one, and the Anthropic Rust SDK sends it with your requests. The current beta version of the SDK sends `2026-10-21`.

The crate's version number is a separate thing: it identifies the SDK release and follows semantic versioning (SemVer) as Cargo defines it. The value `2026-10-21` belongs to this version of the SDK, so confirm it for the release you have installed before passing it along.